# Questions and Answers: Cloud, Remote and Background Work in Claude Code

**Why does `/code-review` show the `ultra` option when I am not signed in to claude.ai?**
The `ultra` option is the cloud review, and it requires a claude.ai account. Claude Code 2.1.172 (June 10, 2026) kept the option visible for users who were not signed in and added an explanation of that requirement. Seeing the option does not remove the need for the account.

**Why did Claude Code stop suggesting `/loop` in my remote session?**
Version 2.1.172 stopped promoting `/loop` in remote sessions. The reason given was that pending loops there don't keep the container alive.

**Does a background session lose the flags I started it with?**
Version 2.1.169 (June 8, 2026) made background sessions preserve their flags across retire and wake. The flags named were `--ide`, `--chrome`, `--bare` and `--remote-control`, along with others.

**Why can't my background session edit the shared checkout?**
Such edits are blocked until the session enters a worktree through `EnterWorktree`. From version 2.1.169, background sessions were told about the block, so they did not waste an edit that would be rejected.

**Can one Claude session pass a permission request to another on my behalf?**
No. Version 2.1.166 (June 6, 2026) removed user authority from messages that other Claude sessions relay with `SendMessage`. The session receiving a relayed permission request refused it, and auto mode blocked such requests.